`too_many_connector_requests` is an error code that the Claude API's List Connector Request Requesters endpoint can return, with HTTP status 400. The code appears as the value of `error.details.error_code` in the response body. The endpoint, which lists the members who asked for one directory connector, can also return the general HTTP errors that any method can. It belongs to the Connectors API, which is in beta and available only to Claude Enterprise organizations without HIPAA readiness enabled.